An operations engineer at a video-editing startup prefers shell scripts to client libraries. She is writing cURL commands to connect a company bucket on Google Cloud and needs to know which headers belong on each call.

Her task is customer-owned storage, part of Enterprise Frontier Safeguards (EFS, in beta), which keeps a workspace's Sealed Safety Data in a bucket in your own cloud account. With cURL, every Admin API request for this setup on Google Cloud Storage sends two fixed headers, `anthropic-version: 2026-10-21` and `anthropic-beta: efs-2026-10-01`. She adds these options to each command, along with her `org:admin` access token:

```bash
-H "anthropic-version: 2026-10-21" \
-H "anthropic-beta: efs-2026-10-01" \
-H "authorization: Bearer $ANTHROPIC_AUTH_TOKEN"
```

Both headers go on all of the setup requests, whether a call registers the bucket or attaches it to a workspace.